The Linked billing flow (beta, Claude API) has a fixed order:

1. The developer creates a user profile, a record in the developer's organization that stands for the customer.
2. Someone at the customer clicks the "Link your Claude organization" button in the product.
3. That person approves the app on Claude's approval page, which requires the Admin or Billing role in the customer's Claude organization.
4. The developer's back end sends the customer's requests as the app's operator service account, a non-human account.

Linking happens once per customer. The choice of who pays is made again on each request.